A developer searching the Claude SDKs for a method that fetches the legacy usage or cost reports will not find one, because those reports were left out of the SDKs. Requests for them are made with curl. The endpoints in question are `usage_report` and `cost_report`, which together form the legacy Usage & Cost Reports on Claude Platform.